**Decision guide: does You.com Agent Skills match your project?**

Three questions help a developer check a project against You.com Agent Skills, a plugin that can be found on claude.com in the Claude plugin marketplace. The answers below follow what the plugin's marketplace listing says it offers.

**What are you building with?** A guided integration exists for teams working in the Claude Agent SDK, the OpenAI Agents SDK or the Vercel AI SDK. Projects built on LangChain, crewAI or Microsoft Teams.ai are covered as well. A developer who uses none of those six can look at the two remaining guided integrations, one for the direct REST API and one for a bash CLI.

**What should the agent do?** The plugin provides You.com agent skills for content extraction, for web search, and for research with citations. An agent that has to cite what it found falls under the research skill, and one that has to extract content falls under contents. The listing's full set of skill areas is search, contents, research, finance, and integration discovery, so finance work is also within its stated range.

**Which connection or payment topics do you need explained?** According to the listing, You.com Agent Skills includes guidance on API-key and OAuth use, on MCP and ARD, and on MPP/x402 payments.

As an example, a crewAI developer who wants cited research and plans to use an API key would find a match on all three questions: crewAI has a guided integration, research with citations is a listed skill, and API-key guidance is included.